**What `gen_ai.usage.input_tokens` already covers**

The value of `gen_ai.usage.input_tokens` on a Claude OpenTelemetry span is inclusive of prompt cache activity. Tokens read from the cache are in it, and so are tokens written to the cache. The cache attributes therefore describe tokens that this number has already counted. When building a token total from spans, sum this attribute with `gen_ai.usage.output_tokens` and leave the cache attributes out.